While designing the sessions table for a tax-season practice simulator, a developer gets stuck on two columns. What identifies the environment where Claude's work lives, and how will the app know when that environment lapses?

Both values come back from the Claude Messages API. Agent Skills run in a code execution container, and the first request that lists Skills without a container ID creates one. The response's `container` object then reports the container's `id` and an `expires_at` timestamp.

```python
response = client.messages.create(
    model="claude-opus-5-6",
    max_tokens=4096,
    container={
        "skills": [{"type": "anthropic", "skill_id": "xlsx", "version": "latest"}]
    },
    messages=[{"role": "user", "content": "Create a practice ledger and analyze it"}],
    tools=[{"type": "code_execution_20250825", "name": "code_execution"}],
)
print(response.container.id, response.container.expires_at)
```

This Python SDK call fills both columns. A later request reuses the container by passing the stored value as `"id"` in `container`.